`updated_at` is a read-only string on the `anthropic_telemetry_destination` resource of the Anthropic Terraform provider. It gives the time of the last change to the OpenTelemetry destination's configuration or state. Changes to `delivery_health`, the block of recent delivery results, don't move it, and neither does adding or removing a single workspace on the destination's list. An update that changes the list does move it. Any update that sets a header value always changes `updated_at`, even when the value is the same as before.